**Q: We log people in with SAML, not OpenID. When my MCP client asks our identity provider for an ID-JAG, what do I send as the subject? Is the raw SAML assertion the only choice?**

It is one of two. In MCP Enterprise-Managed Authorization, the client requests an ID-JAG (Identity Assertion JWT Authorization Grant) with a token exchange request. There, `subject_token` holds the Identity Assertion saved from the user's login, and `subject_token_type` states what type it is. The assertion is either an OpenID ID Token or a SAML assertion. As a SAML client, you have an alternative: exchange the assertion for a Refresh Token, and send that Refresh Token in the ID-JAG request instead.